`claude plugin validate` in Claude Code identifies a marketplace's plugin entries by index in its messages, writing a location as `plugins.1.source` or `plugins[1].source`. A message that begins with an entry index followed by `plugin.json →`, such as `plugins[2] plugin.json →`, concerns that plugin's own files. Some warnings mention Claude Desktop, and those flag names that Claude Desktop rejects.